Priya runs the backend for a small ticketing company. She knows precisely what she wants changed: every date in one export module should use a new format, and nothing else should move. She also has three hours of meetings ahead and no wish to watch a terminal between them.

A Claude Code cloud session fits this job better than a local one. A cloud session runs Claude Code on cloud infrastructure instead of on her machine, working with code from her GitHub repositories. It is the right choice when a task is well defined, the requirements are clear, and mid-task steering isn't expected. Priya can open claude.ai/code, select the repository, describe exactly what must be done, and leave the page. She returns when the work is complete. If she expected to redirect Claude along the way, a local session would serve her better.